# How to choose access and limits for Code in Claude Desktop on 3P

Code is the embedded Claude Code interface in Claude Desktop on third-party (3P). These steps are for the administrator who deploys the app. Set every key below in the place where your devices get their configuration.

1. **Decide which devices get Code.** It is on by default, so devices that should have it need no change. For devices that shouldn't, turn off Code in the configuration that you deploy to them.

2. **Limit folders.** List the folders that Claude works in with `allowedWorkspaceFolders`. Limit reads with `blockReadsOutsideWorkingDirectories`.

3. **Limit the network.** List the hosts that shell commands can reach with `allowedEgressHosts`. The key has an earlier name, `coworkEgressAllowedHosts`, which you use in two situations: on a Claude apps gateway, and on Claude Desktop versions before 19.28495.0. The list doesn't block Web Fetch to other hosts. Find out what an unset key does before you decide to skip it.

4. **Limit tools.** `disabledBuiltinTools` removes tools, and `builtinToolPolicy` requires approval for them.

5. **Set permission modes.** Configure Auto mode, and remove bypass permissions mode with `disableBypassPermissionsMode`.

You choose only the limits that you need. The folder and network limits from steps 2 and 3 reach shell commands through a sandbox, which doesn't run on Windows devices or on some other machines and configurations. They are also supplied as managed policy, which Claude Code by default ignores when a session has Claude Code's own managed settings.